# Service Accounts in the Claude API: Scope and Authentication

The beta organization part of the Claude API reference includes a group of endpoints named Service Accounts. All of them share one base path, `/v1/organizations/service_accounts`. Five operations act on service accounts themselves: create, list, get, update and archive. Three more deal with the workspaces tied to a service account: adding a workspace, listing the workspaces and removing one. That makes eight endpoints in total.

One authentication rule applies across the whole group. Each request must carry an OAuth access token that has the `org:admin` scope. Admin API keys are not accepted by any of the eight endpoints, and this holds for the operations that only read data as much as for those that change it.

A token with the right scope has two possible origins. The first is a login command:

```
ant auth login --scope org:admin
```

The second is a workload identity federation rule, where workload identity federation is abbreviated WIF. The reference points readers to a guide titled "Manage WIF with the Admin API" for more on that subject.

The two endpoints that sit directly on the base path show how the HTTP method selects the operation:

```
POST /v1/organizations/service_accounts
GET  /v1/organizations/service_accounts
```

The POST request is Create Service Account, and the GET request is List Service Accounts. Neither path contains an identifier. Both calls follow the group's rule, so an `org:admin` OAuth access token is needed to create an account and equally to see the list of accounts.